**What `disableSideloadFlags` rejects**

`disableSideloadFlags` is a Claude Code managed setting aimed at plugins and agents loaded from outside a marketplace. At startup it rejects `--plugin-dir`, `--plugin-url`, `--agents`, the Agent SDK `plugins` option, and folders named in the `CLAUDE_CODE_PLUGIN_DIRS` variable. It also acts after startup: plugin folders that an Agent SDK application adds mid-session with the `addPlugins` option are refused.